Conductor, Cresta's agent builder on the Claude Agent SDK, is measured on how well it builds agents. Cresta runs it through four build tasks: build a new agent, write a test case for one, change an agent that already exists, and perform root cause analysis. When a new Claude model is launched or the Conductor framework is updated, Cresta reruns these evaluations with the same tasks and same scoring, identifying what improved and what still needs work before anyone commits to the change.